**Gateway hint headers**

Gateway hint headers are routing hints that Claude Code v2.1.273 or later can attach to its API requests. Each one states a fact about the individual request that a gateway or router can use to schedule, cache, or attribute it; `x-claude-code-request-class` and `x-claude-code-compaction` are examples. The headers contain no prompt text and no file contents, and all values are printable ASCII. They are on by default only for direct connections to the Anthropic API; elsewhere they require `CLAUDE_CODE_GATEWAY_HINT_HEADERS=1`.